`not_captured` is never how the Compliance API reports a customer-managed encryption key that cannot be used. An unusable key shows up instead as the 503 "Captured content is temporarily unavailable. Try again shortly." on the local session messages endpoint, worded exactly as it is for a transient fault. The only sign that the key is responsible is that the error keeps recurring for that organization. When it does, stop walking the organization's transcripts and check the key's status in your key management service.